**Which tools come with the Customer.io connector for Claude?**

The connector exposes nine tools, as listed in the Claude marketplace:

```
cio_auth_status
cio_delete_api
cio_feedback
cio_prime
cio_read_api
cio_schema
cio_skills_list
cio_skills_read
cio_write_api
```

Three of them divide up the operations on your Customer.io data: `cio_read_api` for reads, `cio_write_api` for writes, and `cio_delete_api` for deletes, so that each kind can be approved on its own. `cio_skills_list` and `cio_skills_read` give Claude the skills kept current on the server, and `cio_schema` provides schema lookup. The remaining three are `cio_auth_status`, `cio_feedback`, and `cio_prime`.